**Built-in fetch tool and Claude Tag domain blocks**

The built-in fetch tool is a tool Claude uses to open pages while working in Slack through Claude Tag. In an Anthropic-hosted environment, the pages it opens follow the environment's network access setting. A Claude Tag domain block doesn't apply to them, whether the block sits on a channel, a workspace, or the **Slack** scope that covers every connected workspace. Those blocks decide what Agent Proxy does with the requests it receives, so adding one isn't enough to keep the fetch tool from opening a host.